When a host asks a participant to accept individual recording in the Zoom Video SDK for Web, the app needs a way to send back yes or no. The Zoom plugin's cloud recording guide ties the two choices of a consent dialog to methods in its example `RecordingManager` class, each of which awaits a call on the recording client:

```javascript
async acceptConsent() {
  await this.recordingClient.acceptIndividualRecording();
}

async declineConsent() {
  await this.recordingClient.declineIndividualRecording();
}
```

The SDK methods behind the answer are `acceptIndividualRecording()` and `declineIndividualRecording()`.